The Sonatype Guide plugin for Claude Code gives developers three capabilities, according to its Claude marketplace listing. It scans a project's dependencies for known vulnerabilities. It recommends secure versions of those dependencies. It also evaluates open-source components using security, licensing and quality metrics. All three tasks are done without the developer leaving the editor.